**Q: Our bucket is on Google Cloud, and a failed External Storage check from the Claude API came back with a `role`. I take it that doesn't mean an IAM role the way it would on AWS. Have I got that right?**

You have. In the External Storage beta, the `role` field of `BetaExternalStorageFailedCheck` names the part of your access grant that the failed check is about, and what it points to depends on the cloud. On AWS, it is one of the IAM roles your setup created. On Google Cloud, it is the grant to one of Anthropic's service accounts. A value such as `ingest` is only a name, with no data of its own. The field is `null` when the check is not about one of those roles or grants.